**Telling the Python client which Foundry resource to use**

An administrator at a logistics firm sends Wei a short message: the team's Foundry resource is ready, and here is its name. Wei is writing a Python tool that summarizes delivery notes with Claude, and he cannot see where in his code that name belongs.

In the Anthropic Python SDK, the Foundry client `AnthropicFoundry` accepts a `resource` argument, and its value is the name of the developer's Foundry resource. Wei passes it when he constructs the client, next to his API key:

```python
from anthropic import AnthropicFoundry

client = AnthropicFoundry(
    api_key="...",
    resource="my-resource",  # your Foundry resource
)
```

Here `"my-resource"` is an example value, which Wei swaps for the name the administrator gave him. The `resource` argument is also passed when the client authenticates through `azure_ad_token_provider` with Azure AD (Microsoft Entra) instead of an API key.